Adding an extra field, such as a reviewer comment, invalidates an answer written to an Enterprise Frontier Safeguards (beta) Case bucket. Only six fields are accepted: `schema_version` (the number `1`), `case_id`, `submitted_at` (ISO 8601 with an offset), `determination` (`violation` or `no_violation` for the whole case), `policy_categories`, and `verdicts`. The first four must be present. These are the field rules of the Safety Case response file, shown here with only the required fields:

```json
{
  "schema_version": 1,
  "case_id": "rvc_01Hq3Zt8KpWv5NcR2yLbXs7D",
  "submitted_at": "2026-11-25T16:02:10Z",
  "determination": "no_violation"
}
```